An analyst at an investment firm has seen a colleague demo a chat app that produces a deal recommendation, and he asks how the work is divided behind the chat window. The app was Deal Desk, Anthropic's Claude Managed Agents workshop sample in the `anthropics/cwc-workshops` repository. One agent, the coordinator, leads the research. It delegates to four research sub-agents, which work in parallel. It also reads lessons from prior deals out of a memory store, and it can reach Linear via MCP plus a Vault, where the Vault holds the end user's Linear token. The coordinator's final product is a graded investment thesis. The companies and financials it works on in Deal Desk are all fictitious.